# Review: a pull request that adds Claude Code project files

**Change under review:** a new `CLAUDE.md`, a new `.claude/commands/ship.md` and an edit to `.claude/settings.json`.

**Comment 1, on how `CLAUDE.md` was started.** Running `/init` was the right first step. It scans the project and writes `CLAUDE.md` with build commands, architecture and conventions, and every future Claude Code session loads that file automatically. One early run is enough for a repo that we will work in more than once.

**Comment 2, on length.** The hand-written additions brought the file to five screens. Please cut it to under two, because longer files get skimmed. Keep what tooling can't enforce and what a new teammate would get wrong on day one.

**Comment 3, on wording.** This rule sits deep inside a paragraph:

```
Historically we have tended to release from a branch other than main,
and it is generally nicer if handlers avoid touching the database.
```

When Claude Code doesn't follow `CLAUDE.md`, the usual causes are length, vagueness and rules buried in prose. Move the hard rules near the top and use imperatives:

```
Deploy from release, not main.
Never call the DB directly from a route handler.
All IDs are strings.
```

**Comment 4, on `.claude/commands/ship.md`.** This legacy path still works and creates `/ship`. Commands have been merged into skills, though, and the skill form is preferred. Move the text to `.claude/skills/ship/SKILL.md`. The folder name becomes the command, the content is plain English, and the folder can hold reference docs, templates and helper scripts.

**Comment 5, on the settings edit.** Approved. `.claude/settings.json` is the place for a default model that applies to every session, and `/model` opens the picker for switching.